**Won't interrupting an agent with "give the user an update" reminders make its work worse?**

For Claude Sonnet 5.5 at `high` effort, with a tool available for messaging the user, there was no measurable change in task quality. The reminder in question is a one-turn note that your harness appends after the latest tool results when several steps have passed in silence, sent on the Claude API as a turn-scoped system message (beta):

```text
The user hasn't heard from you in a while: say in a few words what you're doing, then continue.
```

Under those two conditions, `high` effort and a user-messaging tool, the model updates the user more often and its longest silent stretches get shorter. Keep the reminders occasional, and stop after two or three if the turn stays quiet.